After asking users short questions about Claude, an organization on a Team or Enterprise plan may want to know how many people responded and how results differ between groups or between surfaces. It may also want the data as a file for its own analysis. Response rates, a breakdown by surface and group, and one CSV export per survey are all part of the results at Analytics > Surveys.